**Q: My automation has to rename files in a file manager window and then open an image editor. Would Claude's browser use tool handle that?**

That job calls for the computer use tool. On Claude Platform, the computer use tool gives Claude control of a desktop environment through screenshots, the mouse and the keyboard, which covers desktop windows like your file manager and editor.

The browser use tool has a different scope: it lets Claude navigate, read and interact with webpages, and it does so in your own browser environment. Pick it when the whole task lives on web pages, such as gathering listings from a site. The deciding question is whether Claude's target is a webpage or a desktop.